**Q: As I understand it, the Zoom signature covers the timestamp header as well as the body. Is that how the Zoom plugin's example checks it?**

Correct. In the webhook server example of the partner-built Zoom plugin in anthropics/knowledge-work-plugins, `verifySignature` reads the `x-zm-signature` and `x-zm-request-timestamp` headers and returns false when either one is absent. The message it hashes joins `v0`, the timestamp and the stringified body with colons. It computes HMAC-SHA256 of that message in hex with the webhook secret (`WEBHOOK_SECRET_TOKEN`), adds the prefix `v0=`, and compares the result with the signature header.

```javascript
const signature = req.headers['x-zm-signature'];
const timestamp = req.headers['x-zm-request-timestamp'];

if (!signature || !timestamp) {
  return false;
}

const message = `v0:${timestamp}:${JSON.stringify(req.body)}`;

const hashForVerify = crypto
  .createHmac('sha256', WEBHOOK_SECRET_TOKEN)
  .update(message)
  .digest('hex');

const computedSignature = `v0=${hashForVerify}`;

return signature === computedSignature;
```